**Q: A coworker told me Claude on Google Cloud runs serverless and scales as our load grows. Did she get that right?**

A: She did. Claude on Google Cloud, the offering for running Anthropic's Claude models on Google Cloud, uses serverless infrastructure that scales with the workload. Anthropic says this lets teams get started immediately, and it also claims that the infrastructure "provides exceptional performance." Anthropic's partner page groups these points under the heading "Simple to deploy, made to scale," tying the quick start and the ability to grow with demand to the same serverless foundation.